**Extracting direct quotes with a Claude follow-up prompt**

Claude can extract direct quotes from discovery documents when asked in a follow-up prompt after the main analysis. A lawyer might request the specific emails where a vendor blamed the client for each missed milestone, with the vendor's exact words organized by milestone. This avoids manually sifting through large documents. The quotes should be checked for accuracy before they go into briefs or client communications.